The number 32,000 marks the point where a Claude thinking budget calls for a different way of sending the request. A job that sets `budget_tokens` to 40,000 under extended thinking, the deprecated fixed-budget mode for earlier Claude models, is a long request that may time out. For any budget over 32,000 tokens, the way to avoid timeouts is batch processing.